**`serveStdio` and `createMcpHandler`**

`serveStdio` and `createMcpHandler` are the transport entry points in v2 of the MCP TypeScript SDK. Each takes the server factory, `createServer`, a function that builds an `McpServer`. `serveStdio(createServer)` calls it once for the stdio connection. `createMcpHandler(createServer)` calls it once per HTTP request, so the HTTP server keeps no state between requests and scales horizontally as-is. One file can serve both transports; the complete example in the mcp-builder skill's v2 guide picks one from the `TRANSPORT` environment variable.

```typescript
serveStdio(createServer);       // one call for the stdio connection
createMcpHandler(createServer); // one call per HTTP request
```